**Inline `!` shell commands in Claude Code auto mode**

Inline `!` shell commands are shell commands written inside a skill or a slash command. Claude Code 2.1.271, released September 14, 2026, changed how auto mode handled them: they followed default-mode permission rules rather than going to the classifier. When no rule decided a given command, it ran as a reviewed tool call.